**Assembling `text` blocks into cited lines from a Claude response**

`text` blocks in a cited Claude API response need not match lines one to one when the prompt asked for one "field: value" line per field. A parser reads the blocks in order, appends each block's text to the current line, and starts a new line at every newline character. It attaches a block's `citations` to every line containing part of that block's text, since a cited block can hold only a value or a whole line. This Python function takes the `content` list as dictionaries:

```python
def build_lines(content):
    lines = [{"text": "", "citations": []}]
    for block in content:
        if block["type"] != "text":
            continue
        for i, part in enumerate(block["text"].split("\n")):
            if i > 0:
                lines.append({"text": "", "citations": []})
            lines[-1]["text"] += part
            if part:
                lines[-1]["citations"].extend(block.get("citations") or [])
    return lines
```